`on-work.sh` is the script that the `ant beta:worker poll` poller invokes per work item in the MongoDB cookbook's self-hosted sandbox for Claude Managed Agents. It reads four variables set by the poller: `ANTHROPIC_WORK_ID`, `ANTHROPIC_ENVIRONMENT_ID`, `ANTHROPIC_SESSION_ID` and `ANTHROPIC_ENVIRONMENT_KEY`. It then drains the work JSON arriving on stdin and execs a per-session container with `--rm`, in the foreground. The script is idempotent, so a duplicate work item for a session that is still live is a no-op.